**Q: Am I right that the Zoom plugin's Meeting SDK skill goes past basic joining, into things like bot tokens and breakout rooms?**

Yes. The `build-zoom-meeting-sdk-app` skill links feature references on these Zoom Meeting SDK topics:

- SDK JWT generation (`references/authorization.md`)
- Bot authentication, comparing ZAK vs OBF vs JWT tokens (`references/bot-authentication.md`)
- Programmatic breakout room management
- AI Companion controls in meetings
- Webinar SDK features
- Joining multiple meetings or running multiple instances

For debugging, it offers a signature root-cause playbook (`references/signature-playbook.md`), a triage intake guide on what to ask first to turn vague reports into answers, and a troubleshooting reference of common issues and solutions.